Suppose a math-proof siege run proves its goal, raises the target to a more significant statement, and then fails to prove the new one. The draft proof's main claim in that situation is the goal that was proved. The unproved, raised goal is not shut out of the commit wave, though: any concrete route toward it can still receive a commit query asking for a full proof. This rule sits in the SELECT BRIEF of the `/math-proof:siege` skill, from the math-proof plugin for Claude Code.